Someone who wants Claude to watch a video, locate moments by what is spoken or what appears on screen, and hand back clips ready to play and share can begin with a public link or with a video from their own VideoDB library. The Claude marketplace lists the connector for this job under the name VideoDB, at claude.com/marketplace/plugins/videodb-connector.